An engineering director at a game studio wants all programmers to have Claude's coding tool. Only the live operations crew should get quicker model options, and only the application security pair should be hunting vulnerabilities with Claude. She assumed it was all one switch.

Claude Enterprise custom roles list these as three separate capabilities. Claude Code grants access to Claude Code. Fast mode grants access to faster model options for Claude Code. Claude Security lets members find and fix security vulnerabilities in their code with Claude.

She can create a programmer role with Claude Code, a live operations role that adds Fast mode, and a security role with Claude Security, applied to members set to "Custom." The security pair also needs the Claude Code cloud sessions capability, because without it users can't start fixes in Claude Security.